**`verify`: standard-library signature checking for Inference hooks**

`verify` tells a Python AI security server (the verdict service in Inference hooks, Claude Enterprise only) whether Anthropic signed a request. It compares bytes, since `hmac.compare_digest` raises on non-ASCII `str` input. Standard Webhooks also publishes libraries for most languages.

```python
import base64
import hashlib
import hmac
import time

TOLERANCE_SECONDS = 300


def verify(secret: str, headers: dict[str, str], body: bytes) -> bool:
    lowercased = {name.lower(): value for name, value in headers.items()}
    try:
        message_id = lowercased["webhook-id"]
        timestamp = lowercased["webhook-timestamp"]
        signatures = lowercased["webhook-signature"]
    except KeyError:
        return False  # unsigned request

    try:
        signed_at = int(timestamp)
    except ValueError:
        return False
    if abs(time.time() - signed_at) > TOLERANCE_SECONDS:
        return False

    try:
        key = base64.b64decode(secret.removeprefix("whsec_"), validate=True)
    except ValueError:
        return False
    if not key:
        return False  # empty key: anyone could forge a signature

    payload = f"{message_id}.{timestamp}.".encode() + body
    expected = b"v1," + base64.b64encode(
        hmac.new(key, payload, hashlib.sha256).digest()
    )
    return any(
        hmac.compare_digest(expected, candidate.encode())
        for candidate in signatures.split()
    )
```